**Transactions, session changes and temp tables over the Snowflake SQL API**

Transaction control with `BEGIN`, `COMMIT` or `ROLLBACK` has only one supported place in the Snowflake SQL API v2. The same restriction covers `USE`, `ALTER SESSION`, assigning session variables, and creating a temporary table or stage. All of these must sit inside a multi-statement request, meaning several statements submitted together. There, says the snowflake-api skill in Anthropic's claude-tag-plugins repository, DDL, DML and SELECT can be combined, and the second statement can see a temp table made by the first.